# How to report controls in a binder-gauntlet dossier

A control gives a reviewer a reference for reading the scores of designed binders. The dossier template of binder-gauntlet, a miniprotein binder skill in Anthropic's life-sciences repository, builds controls into several parts of the report.

1. **Assemble four kinds of control.** The template names one or more positives, scrambles, an unrelated folded protein and a decoy target. Give each positive its name and provenance, in a form like "chain B of PDB xxxx".

2. **Run them through the identical protocol** used for the designs, and keep their numbers.

3. **Report them under "Binding evidence beyond the objective."** That part opens with a table setting the predictors used in design or scoring against those used for checking. Each design gets its interface confidence summarized per predictor × seed, its DockQ and iRMSD (measures of agreement between two poses) relative to the designed pose, and a consensus call. Add one sentence on independence, naming which checking models share training data or architecture with the design tools.

4. **Put the positive control beside the designs under "Interface metrics."** The quantities are buried SASA (solvent-accessible surface area), shape complementarity, H-bonds and salt bridges, buried unsatisfied polar atoms and interface hydrophobic fraction. Treat them as uncalibrated unless Rosetta or FoldX is available.

5. **Add the controls to the per-design CSV as extra rows.** A `role` column takes the values design, positive_control, scramble or decoy. The binder sequence comes first so rows can be joined to other design tables, followed by one column per quantity with clear names and units, for example `boltz_dockq_to_design_min`, `monomer_plddt`, `consensus_pass` and `homodimer_iptm`.